Farid maintains a client library and has seen specifications that looked fine on paper but never worked across different vendors' servers. He asks what working code a new file-access standard for AI agents must show before its authors call it done.

The Model Context Protocol (MCP) Filesystems Working Group, which applies filesystem semantics to MCP Resources, includes two implementation requirements among its success criteria. First, there must be reference implementations in at least two Tier 1 SDKs. Second, two independent server implementations must exercise the adopted filesystem operations against a common client.

A single SDK or a single server would fall short. Farid can check for both on top of the other criteria: accepted Extensions Track SEPs (MCP proposals) and a resolution for each open proposal in this space.